Provisioning finished cleanly on the pilot machine, and Oskar, who manages IT for a design agency, is ready to call it done after a glance from his own admin account.

For the Claude Desktop on third-party (3P) offline package on Windows, the final check uses a different person. Users get the app only after they next sign in to Windows. Oskar asks a designer who has no administrator rights and who has used Claude Desktop before to sign in and confirm three things: a conversation starts, a task starts, and earlier conversations are listed.

If any of those fails, he contacts his Anthropic representative. Because replacing a same-version standard package is done on one device first, this check closes the pilot before he moves on to the remaining machines.